Say a developer sets a latency target for a Claude application along with no extra cost and no drop in quality, and the target proves unreachable on those terms. The useful result is then a plain statement of that finding, plus what loosening each restriction would gain, measured if the testing budget covered it and marked as an estimate if not. Whether to loosen anything stays with the developer. This is how `/claude-api latency-optimize` handles limits that conflict.